Will leaving the $5 / $25 legacy Opus model raise or lower the base rate per million input / output tokens? For three destinations it goes down: Claude Opus 5.6 charges $4 / $20, Claude Sonnet 5.6 charges $2 / $10, and Claude Haiku 5.5 starts from $0.10 / $0.50. Just one current model sits higher than Claude Opus 5, at $8 / $40, and that is Claude Fable 5.2.